A plant with no API to offer can almost always hand over a nightly CSV file, because somebody's Excel report already depends on such a file being produced. The Claude for Manufacturing plugin uses this argument for the bottom rung of its seven-tier access ladder, the ordered list of data paths in the `custom-connector` skill. That rung is presented as the floor that always works, and the rest of the plugin already assumes it. It is Tier 7, the scheduled export contract.